The `mcp-tunnel` Secret must be kept when you clean up after a leaked connect token on a Helm install of a Claude Enterprise MCP tunnel. The Secret to delete is the one whose name you recorded from `tunnel.connectTokenSecret` before switching to a new Secret. That deletion is the final step of replacing a token that you store yourself. For an install with another name, read that name wherever `mcp-tunnel` appears.